**Can each worker renew a customer's Claude token itself whenever it spots one close to expiry?**

Avoid that design. With Claude Platform Linked billing (Claude Platform OAuth, beta), a refresh token resent more than 30 seconds after its first use ends the customer's connection, and independent workers could send a token that is already used. Put refreshing in one service, and let it run only one refresh per customer at any moment. When that service is replicated, the replicas share a lock, taken before reading the customer's stored tokens and released only once the new tokens are stored. Order matters too: persist the new refresh token first, and only then start using the new access token. These steps ensure that a used refresh token never goes out late.